**Can I count on `spend_summary` always being filled in? My reviewer screen for Claude Enterprise usage requests reads everything from it.**

Usually, but add a null check. In the Spend Limits API, a `pending` increase request normally includes a live `spend_summary` with the requester's current effective spend limit and period-to-date spend, which is enough for an admin to decide without a second lookup. It might be `null` on a pending request when it could not be computed, and it is `null` on `approved` and `denied` requests.

When it is missing, the member's row from `GET /v1/organizations/spend_limits/effective` reports the effective limit and `period_to_date_spend`. Treat the spend figure as informational, since it might read `"0"` when the reading is temporarily unavailable. These reads need an Enterprise Admin API key with `read:spend_limits`.